Idempotency keys and app events are two mechanisms in the backend guide of Claude Commerce Agents, Anthropic's anthropics/commerce-agents repository. The idempotency key applies to a write that the business's platform deduplicates, and it is derived from the session id and a hash of the cart lines. An app event covers steps the customer finishes outside the conversation, for example a payment page or a verification code: the host queues the event on the session, and the following turn reads it.